The cursor in the Model Context Protocol (MCP) Events extension (SEP-3415, created 2026-10-05) is an opaque, server-defined value that lets a client resume after a disconnect. Because it is opaque, it can encode whatever the server needs: sequence numbers, timestamps or composite positions. A server that wraps a Kafka topic could expose partition offsets as cursors and provide exactly-once semantics within a partition. A database change-data-capture server could use LSNs as cursors and guarantee causal ordering.